**My understanding is that if I edit a reply generated by `/legal-response`, it's treated as a one-off and nothing feeds back to the template. True?**

That is mistaken. The `/legal-response` skill in Anthropic's Legal Productivity Plugin, which drafts replies to common legal inquiries from a team's configured templates, says that "Templates should be living documents". It tells Claude to suggest updates when the user modifies a templated response, so that the template can be improved over time. If a lawyer rewrites a paragraph of a generated reply to a vendor question, for example, Claude is meant to propose a change to the template behind it. The instruction is to suggest an update, which leaves the decision about changing the template with the user.